# The state a Managed Agents event loop keeps: `approved`, `closed` and `done`

A C# client that runs custom tools for Claude Managed Agents (beta) cannot treat each stream event in isolation. Custom tools execute in the client's process, and three variables carry what the loop must remember between events.

```csharp
Dictionary<string, BetaManagedAgentsAgentCustomToolUseEvent> approved = [];
HashSet<string> closed = [];
bool done = false;
```

**`approved`** maps call IDs to calls that the client allowed but has not started. Sending "allow" is not the signal to run, since a confirmation still in the queue can be dropped. The signal is the server's echo with `ProcessedAt` set:

```csharp
case BetaManagedAgentsUserToolConfirmationEvent echo when echo.ProcessedAt != null:
    if (approved.Remove(echo.ToolUseID, out var confirmed) && echo.Result == "allow")
        await Run(confirmed);
    break;
```

`Run` executes the tool and sends a `BetaManagedAgentsUserCustomToolResultEventParams` with `CustomToolUseID`, text blocks in `Content`, and `IsError`. Blank output becomes "(no output)". A thrown exception becomes a failure message for the agent to read, with `IsError = true`.

**`closed`** holds the IDs of calls that already have a result. It exists because the server's result can precede the call in the stream.

```csharp
case BetaManagedAgentsUserCustomToolResultEvent result:
    approved.Remove(result.CustomToolUseID);
    closed.Add(result.CustomToolUseID);
    break;
```

The case for `BetaManagedAgentsAgentCustomToolUseEvent` is guarded with `when !closed.Contains(call.ID)`, so an answered call is not run.

**`done`** decides when to leave the loop. It turns true on `BetaManagedAgentsSessionStatusTerminatedEvent`. It also turns true on `BetaManagedAgentsSessionStatusIdleEvent` when `StopReason.Value` is any type except `BetaManagedAgentsSessionRequiresAction`. The idle event's `StopDetails` is worth inspecting before exit, because it can reveal a refusal.